Late in the afternoon, a legal assistant asks Claude to start a large export of case documents. Nothing arrives right away, and she wants to know how to tell when it has finished and where the output will be.

With the Epiq Discover tools for Claude, which work with the Epiq Discover eDiscovery platform, long-running operations return a job handle, a reference to the work in progress. That handle is polled with `get_jobs`, meaning that the job is checked until it is done. The Claude marketplace listing adds that `waitUntilDone` works well for short jobs. For her large export, the pattern is to start the operation, keep the job handle and poll with `get_jobs`. Once the job is finished, it carries a `downloadHandle` for its output.